**Does setting `strict` to `false` change whose version or display name wins?**

*I maintain a Claude Code plugin marketplace, and several plugins ship their own `plugin.json`. I assumed `strict: false` hands all the metadata over to my entry. Right?*

No. In a Claude Code marketplace entry, `strict` (default `true`) decides whether the entry may add components to a plugin that has its own `.claude-plugin/plugin.json` manifest. Four kinds of metadata ignore that setting and always resolve the same way:

- `defaultEnabled`: the entry's value wins.
- Display fields such as `displayName`: the entry's values win.
- `version`: the manifest's value wins.
- `name`: if the two differ, `enabledPlugins` uses the entry's name and components are namespaced under the manifest's name.

Switching `strict` between `true` and `false` alters none of these four outcomes.